**C# Bedrock client for Claude: where do credentials and region come from?**

*Setting up Claude on Amazon Bedrock in C#. How is the client constructed, and where does the AWS region get set for a US regional model?*

Build `AnthropicBedrockClient` (namespace `Anthropic.Bedrock`) from the awaited result of `AnthropicBedrockCredentialsHelper.FromEnv()`. That result can be null, so guard it with `?? throw`. These default credentials read the region from the `AWS_REGION` environment variable, which should name a region that the `us.` prefix covers, such as `us-west-2`.

```csharp
using Anthropic.Bedrock;
using Anthropic.Models.Messages;

AnthropicBedrockClient client = new(
    await AnthropicBedrockCredentialsHelper.FromEnv()
    ?? throw new InvalidOperationException("AWS credentials not configured.")
);

var response = await client.Messages.Create(new MessageCreateParams
{
    Model = "us.anthropic.claude-opus-4-6-v1",
    MaxTokens = 256,
    Messages = [new() { Role = Role.User, Content = "Hello, world" }],
});
```

The prefix selects the US regional endpoint (CRIS) on `bedrock-runtime`. With Claude Opus 4.6, stay on an SDK release from before the `2026-10-21` API version default.